**Q: I assumed Claude's `pdf` skill needs a long, exact spec before it can produce anything. Is a one-liner pointless?**

A one-liner is a supported starting point. The Claude Cookbook's "Introduction to Claude Skills" (October 2025, default model `claude-sonnet-4-6`, Skills in beta) shows two prompt styles for the `pdf` skill. The short one is a single sentence:

```python
prompt = "Create a professional invoice PDF for $500 consulting services"
```

The detailed style lists the content itself. Its example is a receipt for Acme Corporation that spells out the date, receipt number, customer, three items ($50.00, $75.00, $25.00), a $150.00 subtotal, 8% tax of $12.00 and a $162.00 total, then asks for simple, clean formatting with clear sections. That receipt is intentionally kept simple to ensure clean formatting.